Claude Code, Anthropic's agentic coding tool, belongs to a class of tools that Anthropic says can work for extended periods while maintaining context and building on previous work. How long a session lasts depends on the complexity of the task and the requirements of the project. As a demonstration of sustained technical work without human intervention, Anthropic cited Rakuten's seven-hour autonomous refactoring session in "How to scale agentic coding across your engineering organization."